**A teammate's pull request deletes our rarely used tools from the request body "because tool search will fetch them." Should I approve it?**

Send it back. Claude's tool search tool looks through the definitions in the request, so every tool definition still belongs in the `tools` array, including the rarely used ones. The API needs them there to run the search.

The right change is to keep those definitions and add `defer_loading: true` to each. That flag keeps a tool out of Claude's context until Claude discovers it through a search.

Check one more thing in review: deferring every entry is not allowed. At least one tool must stay non-deferred, and normally that is the tool search tool itself, which should never carry `defer_loading: true`. This applies to both the regex and BM25 variants, on Claude 4.5 and later models.